`ANTHROPIC_BASE_URL` affects whether Remote Control works in Claude Code. When this environment variable points at any host other than `api.anthropic.com`, for example an LLM gateway or a proxy, Remote Control is not available. The remedy is to unset the variable. Remote Control is the feature that lets you continue a local Claude Code session from claude.ai/code or the Claude mobile app.